Tomás, a market researcher, once returned from lunch to find a report built on last year's survey instead of this year's. He now wants to catch that kind of error early. Claude Cowork gives him the chance: when Claude starts a task, it lays out what it intends to do in the progress tab. Skimming that plan takes little time, and he checks it against three questions. Does the plan make sense? Are the steps in the right order? Is Claude using the right sources? If the plan lists the old survey file, or puts the summary before the data cleanup, he redirects Claude then and there, before the rest of the work gets built on the wrong footing.